Hana, an HR partner, hesitates to give Claude a large job because she can't tell what it will do alone and when it will check with her. Unified Claude, which combines chat and Cowork for Claude Enterprise organizations, draws the line at its cloud workspace. By default, Claude works on files and code inside that workspace on its own, and it asks before most actions outside it. "Most" is not "all", and her organization decides whether she can change this default.

When Hana asks Claude to turn a policy document into a one-page FAQ for new hires, Claude builds the file in the workspace on its own. She then reviews what Claude made before she uses or shares it.

Unified Claude isn't yet available where an organization uses zero data retention for Claude Code, the HIPAA-ready configuration, or customer-managed encryption keys.